**I've seen Python code wrap Claude tool schemas in `ToolParam`. Will my tool break if I leave it as a plain dict?**

No, `ToolParam` isn't strictly necessary for functionality. It is a type from the Anthropic Python library that gives you better type checking, and it prevents type errors when you use the schema later in your code. Import it from `anthropic.types` and wrap your schema dictionary, the one containing `name`, `description` and `input_schema`:

```python
from anthropic.types import ToolParam

get_current_datetime_schema = ToolParam({
    # your schema dictionary here
})
```

The dictionary you pass in is the same tool specification you would otherwise assign directly to `get_current_datetime_schema`.